`resource.ID` identifies something attached to a Claude Managed Agents (beta) session, such as an uploaded file. It is the resource's own ID, starts with `sesrsc_` (as in `sesrsc_01ABC...`), and is found on the value that `client.Beta.Sessions.Resources.Add` returns in the Anthropic Go SDK. Detaching relies on it: the ID is the argument after the context, and the session ID moves into the params.

```go
fmt.Println(resource.ID) // "sesrsc_01ABC..."

if _, err := client.Beta.Sessions.Resources.Delete(ctx, resource.ID, anthropic.BetaSessionResourceDeleteParams{
    SessionID: session.ID,
}); err != nil {
    panic(err)
}
```